Deactivating an organization in Claude for Government, which Anthropic does when a tenant administrator asks, affects both rules and people. Routing rules, which place users into organizations, stop matching if they target the deactivated organization. Users who are still in it are deactivated too and cannot sign in. If the organization is reactivated later, those users are not necessarily reactivated with it.